**Q: Fastest and cheapest Claude model? It's for a real-time app, and maybe for subagents too.**

Claude Haiku 5.5. It is the model to consider starting with when you need the lowest latency and price, and both of your cases appear among its example uses. Real-time applications are one, and subagent tasks, where a helper agent handles part of a larger agent's job, are another. Claude Haiku 5.5 also suits high-volume intelligent processing and cost-sensitive deployments that need strong reasoning. Test it thoroughly on your own use case, and upgrade only if you find a specific capability gap.